**The lead can't reach a teammate after resuming**

You exit Claude Code, resume later, and the lead session gets no response from one of its teammates. The fix is to ask the lead to spawn a fresh teammate. The silence is a known limitation around session resumption in agent teams, an experimental feature that is disabled by default: teammates running in in-process mode stay stopped once you have exited and resumed.